**"Can invalidate the cache" sounds like a rare edge case. When someone switches top-level effort on the Claude API, how often did it really happen in testing?**

In the measured case it happened every time. A raw-API probe on a current top-tier Claude model switched the top-level effort 3 times, and the full prefix was re-billed on all 3 switches. The same probe ran 9 continuations with the effort unchanged, and none of them re-billed the prefix.

That result covers one model and the top-level setting on the Messages API. The general warning is that such a change can invalidate all or part of the prompt cache, so run a similar probe on your own model and setup.